Zoom Billing's additional-plan endpoints each carry a single `:master` scope, according to the granular OAuth scopes reference in the Zoom plugin of Anthropic's knowledge-work-plugins repository. There are three of them, and the reference lists no `:admin` scope for any:

```
Subscribe subaccount to an additional plan   billing:write:subscribe_additional_plans:master
Update an account's additional plan          billing:update:additional_plans:master
Cancel additional plans                      billing:update:cancel_additional_plans:master
```

Subscribing uses the write verb, while updating and cancelling both use update.